`checkout` names the branch or commit that a `github_repository` resource checks out for a Claude Managed Agents (beta) session, and C# and Go capitalize it as `Checkout`. Skills discovered in the repository's root `.claude/skills` directory follow that checked-out state. With a branch or commit set, the agent gets the skills as they exist there. Without one, they come from the repository's default branch.